**We have one MCP tunnel on Kubernetes and another on Compose in Claude Enterprise. Do I need two different verification recipes when setup adds a CA?**

The check has the same shape on both. With OpenSSL 3, confirm that the stored certificate authority (CA) signed the stored server certificate:

```bash
openssl verify -no-CApath -no-CAstore -CAfile <ca.crt>
```

What changes is where the files come from. On Helm, you export `ca.crt` from the `mcp-tunnel` Secret and pipe the decoded `tls.crt` into the command. On Docker Compose, you run it with `sudo` on the first host, passing `data/ca.crt` to `-CAfile` and `data/tls.crt` as the certificate. In both deployments, carry on with the switch only when the output says `OK`, and revoke nothing if it doesn't.